**Q: I'm writing a runbook for whoever does our EFS setup on Claude Platform. What's the entry point, and which answers should they have ready?**

Start at portal.anthropic.com, the Verification Portal. Under **Programs**, open **Enterprise Frontier Safeguards** (EFS, in beta), click the setup button shown there, such as **Finish setup**, and follow the prompts. They ask two things about each organization: how it's used, and whether it processes PHI (protected health information). The use must reflect how the organization is really used, whether that's **Internal use** or **Customer use**. Flag **Customer use** in the runbook, because your company can't undo that selection itself. Tell the person to stop at the terms and follow your company's earlier decision on whether to accept them.